**List Bundle Targets (Claude Tag API, beta)**

List Bundle Targets returns the Slack channels and Slack workspaces that a Claude Tag Bundle is attached to. A Bundle Target is the attachment of a Bundle to one such channel or workspace.

```
GET /v1/organizations/claude_tag/bundles/{bundle_id}/targets
```

Results come newest first by `created_at`. The list holds only channels and workspaces that the organization owns. A Bundle that is attached to anything else has no Bundle Target for it.